**Separate runbook entries for the complexity 400 and the compile timeout?**

*I'm documenting on-call steps for our Claude structured outputs service. Two failures are listed: the 400 `Schema is too complex for compilation.` and the 180-second compilation timeout. Do they need different remedies?*

One entry covers both, because the remedy is identical: reduce the schema's complexity. The 400 appears when the combined schemas in a request exceed the API's internal limits on compiled size. The 180-second timeout is the final limit, which schemas with very large compiled results might reach. When simplifying, look at the features that inflate the compiled result by interacting: optional parameters, union types, nested objects, and the number of tools. Keep this entry apart from the 429 and 529 compilation errors, where retrying later is the advice.